To let only some people in a tenant use Claude's Microsoft 365 connector, make the change in Microsoft Entra after the tenant has approved the connector. The work falls to a Microsoft Entra administrator and covers two apps under **Enterprise applications**: first **M365 MCP Server for Claude**, then **M365 MCP Client for Claude**. In each one, list the allowed people or groups under **Users and groups**, keeping the two lists identical. Then switch on the restriction in each app's **Properties** by choosing **Yes** for **Assignment required?**.